# How to sign in to a Claude apps gateway from the Claude Code VS Code extension

Some organizations provide Claude through a gateway of their own, called a Claude apps gateway. The Claude Code extension for VS Code can sign you in to it from the chat panel, the pane where you talk with Claude beside your files.

**Before you begin.** Two conditions must hold: you are running Claude Code v2.1.316 or later, and the gateway URL has already been set on your computer.

1. **Bring up the sign-in screen.** When the chat panel shows a conversation instead, type `/` in the prompt box at the bottom of the panel and pick **Sign in to Cloud gateway**. Pick **Switch account** if the list has no such entry.
2. **Choose the gateway.** Click the **Cloud gateway** button on the sign-in screen.
3. **Verify the gateway's identity.** Check the gateway URL, along with any certificate fingerprint that appears, against the values your administrator published. When they agree, click **Sign in** to accept the URL and **Yes, trust this gateway** to accept the fingerprint. A difference in either value means you click **Cancel sign-in** and report it to your administrator.
4. **Match the code.** Your browser opens a page that displays a code, and the chat panel displays one too. Identical codes let you continue and sign in with your work account. Should they differ, close the browser page and tell your administrator.